An empty project folder is all that exists so far of a genealogy helper that will organize family-tree notes. Its author works in Ruby, wants to try Claude Managed Agents and needs to know what to install and where the calls live.

Setup takes three steps. First, install the Anthropic Ruby SDK:

```bash
gem install anthropic
```

Then load it and build a client:

```ruby
require "anthropic"

client = Anthropic::Client.new
```

Called without arguments, `Anthropic::Client.new` resolves credentials from `ANTHROPIC_API_KEY`, `ANTHROPIC_AUTH_TOKEN` or an `ant auth login` profile. Through at least gem 2.22.0, the client never renews an `ant auth login` sign-in.

The Managed Agents resources sit under the `client.beta` namespace: `client.beta.agents` for agents, `client.beta.environments` for environments and `client.beta.sessions` for sessions. A session needs an agent that already exists, so the agent is created before the first session.